An in-process `type: "sdk"` MCP server is one that the app starting a Claude Code session registers itself. Such servers skip all three of Claude Code's MCP policy checks: the merge of allowlists, the `deniedMcpServers` check and the `allowedMcpServers` check. A denylist entry therefore doesn't block them, and they need no allowlist entry to load. The desktop app's connectors are not covered by this exemption and follow separate rules for how connectors reach Claude Code.